Amara maintains a ticketing server for her retail company's support team. In the add-on that IT copies to each device, she wrote a `transport` field and used a short, memorable address that forwards to the real host. The server doesn't connect in Claude Desktop on 3P.

For a remote MCP server in the `.mcp.json` of a plugin in the organization plugins directory (`org-plugins/`), the rules are narrow. Set `type`, not `transport`, to `http` or `sse`. Besides that, an entry supports only `url`, `headers`, and `oauth`. The `url` must be the final address, because Claude Desktop doesn't follow redirects to another address.

Amara renames the field and swaps the forwarding address for the real one:

```json
{
  "mcpServers": {
    "tickets": { "type": "http", "url": "https://mcp.example.corp", "oauth": true }
  }
}
```